**Matter workspaces in use-case-triage**

Matter workspaces, set under `## Matter workspaces` in the practice-level CLAUDE.md of Anthropic's claude-for-legal `privacy-legal` plugin, are disabled by default for in-house users, so the `use-case-triage` skill uses practice-level context. When they are enabled and no matter is active, the skill asks the user to run `/privacy-legal:matter-workspace switch <slug>` or say `practice-level`. It loads the active matter's `matter.md` for context and overrides, and writes outputs to `~/.claude/plugins/config/claude-for-legal/privacy-legal/matters/<matter-slug>/`. Claude is told never to read another matter's files unless `Cross-matter context` is `on`.